**Troubleshooting: a Connectors setting is visible by name, but its key is unknown**

*Applies to:* Claude Desktop on 3P (third-party deployments), Connectors category. Every key below also works with the Admin Console.

*Symptom:* You know a setting by the name that the app shows and need the identifier for managed configuration.

*Cause:* A key's identifier and its app name are separate, and several differ in wording.

*If the setting concerns MCP (Model Context Protocol) servers:*
- "Managed MCP servers" is `managedMcpServers`.
- "Allow local MCP servers" is `isLocalDevMcpEnabled`.
- "Allowed plugin MCP servers" is `allowedPluginMcpServers`.
- "Blocked plugin MCP servers" is `deniedPluginMcpServers`, with "denied" in place of "blocked".
- "Block MCP servers from users' and repositories' Claude Code files" is `strictPluginOnlyCustomization`, an identifier that does not mention MCP.

*If it concerns tool approvals or timing:*
- "Allow persistent tool approvals" is `mcpPersistentAlwaysAllowEnabled`.
- "Allow persistent approvals for write tools" is a different key, `mcpWriteToolsAlwaysAllowEnabled`.
- "Scheduled-task tool approval lifetime" is `mcpScheduledTaskApprovalLifetimeDays`.
- "MCP tool call timeout" is `mcpToolTimeoutSec`.

*If it concerns desktop extensions:*
- "Allow desktop extensions" is `isDesktopExtensionEnabled`.
- "Require signed extensions" is `isDesktopExtensionSignatureRequired`.

*If it concerns Microsoft 365 sign-in:*
- "Microsoft 365 native sign-in broker" is `microsoftAuthBroker`.
- "Microsoft 365 sign-in with the Windows account" is `microsoftAuthDefaultAccount`.

*Check:* Compare the identifier character by character. The local MCP key and both extension keys start with `is`, the approval and timeout keys start with `mcp`, and the two Microsoft 365 keys start with `microsoftAuth`.